**`claude agents --json` and backgrounded named sessions**

`claude agents --json` reports Claude Code's sessions, and v2.1.246 corrected how it counted a named session that had been moved to the background. From that release, backgrounding a named session produced a single listing. In earlier versions, the terminal in which the user pressed `←` to background the conversation could show up in the output as a second session carrying the same name. The command belongs to agent view, Claude Code's research-preview screen for background sessions.

```bash
claude agents --json
```